A quality technician at a small plant pastes an operator's report into Claude on a morning when the plant's quality documents cannot be reached. She needs to know whether this defect has come up before.

The `inspection-to-capa` skill in the Claude for Manufacturing plugin gives a fixed response for this. If the quality document library is unavailable, Claude is told to report "no searchable history available" at step 3, the history search. The skill forbids silence here, because a report that says nothing about history reads as "no recurrence."

The difference matters for what she does next. The skill treats a recurrence after a closed corrective action (CAPA) as a materially different finding from a first occurrence, and the explicit wording tells her that the check could not be made.